**Case study: a mistyped domain with only one MCP tunnel in play**

An administrator installed a Claude Enterprise MCP tunnel with Docker Compose and mistyped `TUNNEL_DOMAIN` in the first host's `.env`. The setup component stores the domain at its first run and can't check it. After the correct value was deployed, the administrator had to work out how much of the credential cleanup applied.

Two of the cleanup steps, the certificate authority (CA) fingerprint comparison and the revocations on a wrong tunnel, matter only when another tunnel is involved. Three questions settle that:

- Did this install or an added host use another tunnel's ID or tokens? No.
- Did setup run for another tunnel? No.
- Does another tunnel list the CA? No.

A single yes would have made both steps necessary. With three answers of no, they were skipped and no CA was touched.

The setup tokens still needed attention, because that step is always done. The team had obtained two for the correct tunnel, and one was already revoked, so it needed nothing. An Owner revoked the other under **Setup tokens**.

Revocation is the work of an Owner or Primary Owner, who opens the tunnel's page from **Organization settings > Tunnels** in claude.ai. Here only the correct tunnel's page was needed. Had a wrong tunnel been involved, the Owner would also have opened its page to revoke the tokens and CA used there, keeping any that its installs still use.

The remaining steps concern Helm Secrets and Argo CD settings, so they did not apply. A research preview tunnel (**Beta** badge, **Beta token**, or no **Connect tokens** section) follows these steps only on release 3.0.0 or later.